**Do reviews run on the same model as my agents?**

*Our self-hosted Claude Managed Agents setup has agents configured with a few different Claude models. I'm building a spreadsheet to estimate what risk detection will cost, and I assumed I'd price each reviewed session at whatever model that agent used. Correct?*

No, use one model for the whole estimate. Risk detection, the feature that reviews your agents' sessions, calls Claude Haiku 5.5 for each review, so Claude Haiku 5.5 is the model whose rates belong in your spreadsheet. The calls go through your server's inference provider, which charges you for them. Anthropic's model pricing lists the Claude Haiku 5.5 rates that apply on the Claude API.